# Questions and answers: Windows devices and Claude Desktop SSH remote sessions

**Does a Windows device need OpenSSH?**
Yes. Any device that uses SSH remote sessions in Claude Desktop needs the OpenSSH client, which means `ssh` and `ssh-keygen`. The general minimum for making the connection is OpenSSH 7.6, but Windows devices need a newer version than that.

**Can we put a batch file or PowerShell script in front of `ssh`?**
No. Whether the wrapper is first on the `PATH` or named in `sshClientPath` (the setting that pins an `ssh` program by absolute path), it has to be an `.exe` file on Windows. Wrappers ending in `.bat`, `.cmd`, or `.ps1` are not run by Claude Desktop.

**What happens if the program that we pinned isn't on the device?**
SSH connections fail. Claude Desktop never runs some other `ssh` program in place of the pinned one.

**And if the pinned program is there but won't start?**
On Windows, the SSH client built into Claude Desktop can still make the connection. macOS and Linux differ here: a pinned program that can't be run makes connections fail.

**What if nothing is pinned and OpenSSH won't start?**
If `sshClientPath` is unset and `sshTransport`, the setting that chooses between the OpenSSH client and the built-in client, is unset or `auto`, the built-in client takes over. It makes every connection until Claude Desktop restarts.